**Macaly Cloud: What the Plugin Is**

Macaly Cloud is a plugin listed in the Claude marketplace. Its listing summarizes it in one line: "Build and publish websites and web apps, store data, and add user accounts directly from Claude."

A website or web app needs more than its code. It needs a place to be developed, somewhere to keep its data, and hosting that serves it to visitors. Macaly Cloud connects Claude to the hosting, databases and tools needed to build and run websites and web apps. The user describes what they need, and Claude can create it, save its data in a database, and publish it at a URL that the user can share.

According to the listing, projects fall into two broad groups. The first is websites: business websites, landing pages, portfolios and blogs. The second is custom applications, for which the listing names CRMs (customer relationship management systems), customer portals, dashboards, booking systems and internal tools.

The infrastructure comes from Macaly. It provides three things: the cloud development environment in which a project is built, the database that holds the project's data, and the production hosting from which the published project runs. Because Macaly supplies these pieces, the listing says, a user can build and run a project without setting up their own servers.